Clicking a link through Claude's browser use tool doesn't require locating it in a screenshot beforehand. If Claude holds a reference, such as `ref_2` from the text line `link "Getting started" [ref_2]`, it can click that reference. References come from a text result that labels every element, which your application returns for a call like this:

```json
{
  "type": "tool_use",
  "id": "toolu_01UvHU5cDyTZ2vXKf5wCkPqR",
  "name": "read_page",
  "toolset_name": "browser",
  "input": { "filter": "interactive" }
}
```

The member tool being called is `read_page`.